**Q: I thought locking the OTLP endpoint in managed settings meant nobody could switch off Claude Code telemetry. But someone on my team just set `OTEL_LOGS_EXPORTER=none` and their events vanished. What did I miss?**

Locking the destination doesn't lock the exporter selectors, the variables that pick which exporter each signal uses. Claude Code preserves developer-set values of `OTEL_METRICS_EXPORTER`, `OTEL_LOGS_EXPORTER`, and the beta `OTEL_TRACES_EXPORTER`, so a developer remains able to disable a signal or send it to the console exporter. To take that option away, define the selectors in managed settings yourself:

```json
{
  "env": {
    "OTEL_METRICS_EXPORTER": "otlp",
    "OTEL_LOGS_EXPORTER": "otlp"
  }
}
```

If your organization delivers settings from more than one admin source, check how the `env` block merges across them.